Follow-up emails stopped going out for one car dealership, and the developer of the tool searches their own Claude Console for something to adjust. The logged refusal is 402 `linked_organization_spend_limit_reached`, and its fixes aren't on the developer's side.

The tool charges Claude API usage to each dealership through linked billing in Claude Platform OAuth (beta). Someone at the dealership with the Admin or Billing role needs to check three places in the Claude Console, since the response doesn't say which applies:

- **Linked platforms:** set or raise the spend cap for this app. It replaces their default cap for all linked platforms.
- **Spend limits:** raise the organization's monthly limit.
- **Billing page:** buy credits, then allow time for the purchase to apply.

A balance above $0 USD doesn't clear the third item, because some credits can't pay for these requests.